**I saw `skills` accepted as a filter on the rate limits list, so I figured I could read our Skills API limits that way. Right?**

Unfortunately not. `skills` is a valid value for `group_type`, the optional query parameter that narrows either Rate Limits API list endpoint (organization or workspace) to one category, but the `data` list it produces is always empty. Neither endpoint returns limits for the Skills API. The same holds for `files` (the Files API) and `token_count` (the Token Counting API).

Six values are valid in total: `model_group`, `batch`, `web_search`, `token_count`, `files`, and `skills`. Only the first three can return entries, so an empty result for one of the last three tells you nothing about the actual limits on those APIs.